A developer writing the storage endpoint for a podcast connector wants to know exactly what will hit it when a user sends an episode from Claude, and whether to plan for resends.

With Claude's file transfers, built on the experimental MCP extension `io.modelcontextprotocol/files`, the MCP server first returns an upload request that lists a target for each file to send. Anthropic's servers then send each file to its target at most once. Every request has a `Content-Length` and the headers that the server listed in the target.

The body depends on the target. Without a `form` field, the body is the file itself, with a `Content-Type` only if the server listed one. With `form`, the request is `multipart/form-data`. His targets have no `form`, so the endpoint reads raw audio bytes, and he lists a `Content-Type` because his storage wants one. The extension may have breaking changes.